After moving a warehouse-inventory agent's definitions into a reusable subfolder, a developer runs `terraform init`. It goes looking for `hashicorp/anthropic` and stops, although the top-level configuration names the right plugin.

The subfolder is now a separate Terraform module, and every module that uses the Anthropic Terraform provider (in beta) has to declare where that provider comes from. A module that lacks the declaration makes `terraform init` try `hashicorp/anthropic` instead of the official `anthropics/anthropic`. Adding this block to the child module resolves it:

```hcl
terraform {
  required_providers {
    anthropic = {
      source = "anthropics/anthropic"
    }
  }
}
```

There is no `version` line here on purpose. The version constraint, such as `~> 0.3.0`, belongs in the root module, and the other modules repeat only the `source`.